**Q: I'm a controller, and close week eats my whole team. Which of Anthropic's finance agent templates handles the monthly close, and how much of it?**

Month-end closer is the template for that work. It runs the close checklist, prepares journal entries, and produces close reports. Anthropic ships it in the finance and operations group of its ten pre-built finance agent reference architectures, which are templates packaging the skills, tools, and data connections a specific workflow needs. Your firm can customize it to its own data sources and review steps. Reconciling general ledger accounts is assigned to a different template in the same group, General ledger reconciler.